Claude in Academy, when turned on for a Team or Enterprise organization, gives users five features that work with Claude: Ask Claude, Chat with Claude, Visualize, Quiz me, and Knowledge checks. Two conditions apply to each user. The person needs an eligible seat in the organization and has to be signed in to Claude Academy while using the features.